To make a Claude Code skill run in an isolated subagent, its author sets a field in the YAML frontmatter of `SKILL.md`, and a second field picks the agent type for that forked run, for example Explore. According to the claude-automation-recommender skills reference in the claude-code-setup plugin, the isolation comes from `context: fork` and the choice of agent type from a line such as `agent: Explore`.